**Q: My team has written a handful of Claude Code plugins. Are we stuck with Anthropic's catalogs, or could we host a catalog ourselves?**

You can create and run your own. In Claude Code, a marketplace is a catalog of plugins that a repository defines in its `.claude-plugin/marketplace.json` file, and yours can operate alongside Anthropic's marketplaces, such as the official `claude-plugins-official`. Many popular plugins are distributed this way, from their authors' own marketplaces, usually GitHub repositories.

People add such a repository in a Claude Code session with `/plugin marketplace add <owner>/<repo>` and install from it with `/plugin install <plugin>@<marketplace-name>`. The Claude Code guide "Create a marketplace" covers setting one up. Keep in mind that Anthropic doesn't review third-party marketplaces.